The publishing coordinator of a research desk lays out final reports in Word. He hears that the analysts will draft a first-coverage report with Claude and wonders whether he will be handed plain text full of pound signs and asterisks.

The report template in the initiating-coverage skill, part of the equity-research plugin in Anthropic's anthropics/financial-services repository, rules that out. It tells Claude to create the final initiation report as a Word `.docx` file using the DOCX skill, with proper styles, headers/footers and formatting. The template puts it this way: "The actual report MUST be created using the DOCX skill. DO NOT generate markdown content." Its list of critical requirements repeats the ban under the label "NO MARKDOWN". The template is itself a markdown file, `report-template.md`, but it only describes the structure, and the deliverable is the Word document.